A subtitle-translation studio has run on a Claude Opus model and now wants Claude Fable 5.2 (`claude-fable-5-2`) for feature-length scripts. Its developer intended to change the model ID, watch what broke, and patch code and prompts by trial and error.

Anthropic provides two guides written for this model that replace much of the guessing. The Claude Fable 5.2 migration guide explains what changes when moving from Claude Fable 5.1 or from a Claude Opus model, so the studio's starting point is covered. The second guide, Prompting Claude Fable 5.2, describes behavioral differences and prompting patterns specific to the model.

The developer reads the migration guide first to see what the move changes, then reviews the studio's translation instructions against the prompting guide. They are at `https://platform.claude.com/docs/en/models/fable-5-2/migration-guide` and `https://platform.claude.com/docs/en/build-with-claude/prompt-engineering/prompting-claude-fable-5-2`.